`~/Claude/Projects`, the Claude data folder, replaced `~/Documents` as the location offered by default when choosing a folder for a new Cowork project in Claude Desktop. The switch took effect on 2026-06-05 with version v1.11187.4. The control affected by this update was Cowork's New project folder picker.